A smart greenhouse controller asks the grower before its agent opens the roof vents through a custom tool. The grower approves, and the client loses power before running the call. After the restart the call still looks as if it needs approval, so the app prompts the grower a second time.

The second prompt is unnecessary. In a Claude Managed Agents session with async tools (beta, header `managed-agents-2026-04-01`), a custom tool call that the client already allowed still shows `evaluated_permission` as `ask`. The value alone doesn't reveal whether approval was given. For a call that was already allowed, the client runs it and returns a `user.custom_tool_result` event without another confirmation. Before opening the vents, the client checks its own record of started calls, because a recorded call must not be started again.